**A New User's Path Through a Marketplace Command**

Claude Code slash commands distributed through a marketplace reach users the author does not know. The command-development skill in the plugin-dev plugin (repository anthropics/claude-plugins-official) has a reference on marketplace considerations, which says these commands need more care than personal ones: they have to run across environments, cover diverse use cases and serve unknown users well. Its templates can be read as stages of such a user's experience, with `/command` standing in for the real command name.

**First run.** The onboarding template has `allowed-tools: Read, Write` and looks for a marker file:

```
if [ ! -f ".claude/command-initialized" ]; then
```

No marker exists yet, so the user sees a welcome, a brief explanation of what the command does, setup notes and a quick start with three entries: `/command [arg]` for basic usage, `/command help` and `/command examples`. The command creates the marker and goes on to the user's request.

**Later runs.** With the marker in place, the welcome block is skipped and normal execution follows.

**After the main work.** The pattern called progressive feature discovery places a tip after the command's main functionality. The sample tip says the command can be sped up with `/command --fast [args]` and points to `/command tips` for more.

**A typing mistake.** The "forgiving" template compares `$1` with common typos, "hlep" and "hepl", asks "Did you mean: help?", displays help instead and exits.

**An unknown option.** When `$1` matches neither `valid-option1` nor `valid-option2`, the template reports the unknown option, suggests the valid ones with `valid-option1` marked as most similar, refers the user to `/command help` for all options and exits.